**When QuickBooks gives totals but no payees**

A 1099 list is built per payee, so category-level totals from QuickBooks are not enough. If the live connection returns only such totals, the fix is for the business owner to export a Transaction List by Vendor, with the CSV serving as a fallback after the connector has been tried. What gets collected from every connected source is service payments to people or businesses within the tax year, leaving out goods, refunds and internal transfers. This procedure comes from the year-end 1099 path of `tax-season-organizer`, a skill in Anthropic's small-business plugin.